An agent harness on the Claude API needs a rule for replies that end abruptly because they ran out of output room. The rule is to record the attempt as failed and avoid sending it again with an unchanged limit. Claude had no way to wrap up early, since the limit's value is never shown to the model; it is a backstop and not a tuning knob. The signal to check for is `stop_reason: "max_tokens"`, which indicates that the request's `max_tokens` cap was hit.